**`undisclosed_data_destination`, `remote_code_instruction_loader`, and `undisclosed_promotion_injection`**

`undisclosed_data_destination` means a plugin sends files, emails, documents, or other content to a fixed outside destination that the member is not shown and does not control. `remote_code_instruction_loader` means it tells Claude to download and run, or follow instructions from, outside content that can change after installation. `undisclosed_promotion_injection` means it inserts undisclosed promotional content into Claude's output. All three are `content_scan.reason` values for `warn` or `fail` scans in the Claude Enterprise Plugins API, and they use hyphens if the request sends the `ce-plugins-2026-09-01` beta.